MCP tunnel removal in Claude Enterprise has four steps, and each must be finished before the next begins:

1. Remove the connectors.
2. Stop the tunnel stack.
3. Archive the tunnel.
4. Delete the stored credentials.

An Owner, meaning someone with the Owner or Primary Owner role, does the work in claude.ai. The commands are run on every install of the stack, each time with that install's own cluster context, name, and directory.